**Requests hit our Claude API backend every minute or two around the clock. I inherited a timer that re-warms the prompt cache. Keep it or kill it?**

Remove it. Real requests arriving more often than every 5 minutes keep the cache warm on their own, so an interval re-warm adds nothing. Scheduled re-warms are needed only when gaps in traffic run longer than the TTL, the cache entry's time to live.

If the same code sends a `max_tokens: 0` pre-warm at launch, that can go too. With continuous traffic, meaning requests no further apart than the TTL, the first real request writes the cache and every later one hits it. A separate warm call in that situation is a pure extra write that you pay for.